**Connectors API availability**

The Connectors API, part of the Claude API, is in beta and is available to Claude Enterprise organizations only. This applies to its List Connector Requests method (`GET /v1/organizations/connector_requests`), which lists the requests that members make for connectors in claude.ai's connector directory. Two kinds of organization cannot use the Connectors API: Claude Platform (Claude Console) organizations, and organizations with HIPAA readiness enabled.